**Replacing the CA of an MCP tunnel in Claude Enterprise**

*I'm new to this and writing our maintenance notes. Our tunnel has something called a CA. What is it for, and will I ever have to touch it?*

CA stands for certificate authority. It signs the server certificate, which in turn identifies your proxy to Anthropic. If the tunnel stack's setup component created the CA, it lasts 5 years.

You do have to replace it eventually, because requests fail after the CA expires. The replacement needs a new setup token, the short-lived credential that lets the setup component add, view, and revoke CAs. An Owner or Primary Owner creates that token in claude.ai, so note in your plan that the work involves them too.